### Sending email from a Go agent without surprises

A team lead on a small sales tool asked: "We let Claude send follow-up emails through the Go SDK's automatic tool loop. I want a person to sign off on each one. Should I wrap that check around the loop?"

Put it inside the tool's handler, the function you pass to `toolrunner.NewBetaToolFromJSONSchema`, and run it before any sending happens. The beta tool runner (`BetaToolRunner`, from the `toolrunner` package) always runs the tools Claude requested and appends both the assistant message and the tool results itself. That leaves your surrounding loop no point at which to refuse a call. The handler does have one: check approval first, and return an error if the answer is no. Handlers for one turn run concurrently, so the check must be safe to call in parallel.